Project opt-in is the step that makes Enterprise Frontier Safeguards (EFS, in beta) on Google Cloud's Agent Platform start using a Cloud Storage bucket. Setting the bucket through the data controls API, a beta API called on the Claude API, is a separate action and does not activate it. Until the customer opts the project in, EFS doesn't use the bucket. The setup guide from the Anthropic account team describes how to opt in.